**When sample requests write to live systems**

An agent built on the Claude API might have a tool that updates records in a live database. Rerunning its requests at several effort settings would perform those updates in production. To prevent that, redirect the replay to a scratch environment or stub the tool first; failing both, drop the unsafe requests from the sweep and state that they were left out. This precaution is called the side-effect gate, and it rests on the rule that a sweep never justifies a production mutation.